Home prices and trends are the subject of five tools that Cotality's MCP server lists in the Claude marketplace. The home price index is covered by `pr-get_home_price_index` and its forecast by `pr-get_home_price_index_forecast`. Trends in listings, markets and rentals correspond to `pr-get_listing_trends`, `pr-get_market_trends` and `pr-get_rental_trends`. All five tool names begin with the `pr-` prefix, one of six that Cotality uses.